Although the Claude Code Analytics API and the Claude Enterprise Analytics API both appear under the Admin API reference, Anthropic provides them as two separate product analytics APIs. The first serves organizations that use the Claude Platform and takes a Console Admin API key, which an organization admin creates in the Claude Console. The second serves Claude Enterprise organizations and takes an Analytics API key, which the primary owner creates in claude.ai. The Claude product that an organization manages determines which of the two it uses.